To learn whether new objects have stopped reaching a Google Cloud customer-owned bucket in the Enterprise Frontier Safeguards (EFS) beta, watch its `slab/` folder. Each detached workspace should send test requests containing no sensitive data, while you rerun the list command until nothing new appears:

```bash
gcloud storage ls --recursive --long gs://acme-claude-retention/8a3f2c1e-5b7d-4e9a-a1c6-2f4e8d0b7c35/safeguards-data/slab/
```

Substitute your own bucket name and organization ID. This direct check is needed because the status set after the final detach may appear early and carries no end date. The Admin API reports it on the bucket's External Storage record as `draining`, and the Claude Console displays **Draining**.